**Check who answers next, and under which account**

Before continuing a saved conversation, ask two things: which model will handle the next turn, and which account will send the request. Should routing or fallback pick Claude Opus 5, expect the remaining turns to lack the newer model's reasoning. Should the account be neither the original nor linked to it, the API discards that reasoning too, so use the original or a linked account. What is lost in both cases is the set of thinking blocks that Claude Fable 5.2 wrote.